`BetaResponseToolInputSchema` is the JSON schema (draft 2020-12) for a tool's input in the Claude API's beta Messages API. It defines the shape of the `input` that the tool accepts and that the model will produce. Its `type` is `"object"`, while the `properties` map and the `required` array of strings are optional and may be null.

```
BetaResponseToolInputSchema object
  type: "object"
  properties: optional map[unknown] or null
  required: optional array of string or null
```